**Finding the process limit that actually applies to a runner**

The process and thread limit that binds a Claude Code self-hosted runner isn't necessarily the one in its own cgroup directory, because a parent directory can hold a smaller number. To determine the effective limit, start at the runner's cgroup directory, move up through every directory above it, and take the smallest figure. A level that shows `max` imposes nothing. The file to read at each level is `pids.max`. Runners belong to self-hosted environments, a public beta available on Team and Enterprise plans.